**New to Managed Agents here. I've made an agent and an environment. How do I actually ask it something?**

Two calls do it with the Python SDK's beta API. First create a session, which pairs an agent with an environment. Then send your question into that session as a `user.message` event:

```python
session = client.beta.sessions.create(
    agent=solo.id, environment_id=env.id, betas=BETAS
)
client.beta.sessions.events.send(
    session.id,
    betas=BETAS,
    events=[{"type": "user.message",
             "content": [{"type": "text", "text": QUESTION}]}],
)
```

In this snippet `solo` is your agent, `env` is your environment, `QUESTION` is the question string and `BETAS` holds the beta flags. A new session doesn't require a new environment. The Claude Cookbook orchestrator-pattern notebook passes one `env.id` to both its multi-agent team session and its solo-agent session.